The OAuth `state` parameter is how the SaaS OAuth guide in the partner-built Zoom plugin, part of Anthropic's knowledge-work-plugins repository, prevents CSRF (cross-site request forgery) attacks. The app creates the value from 16 random bytes encoded as hex and saves it in the session. It then verifies the value when the OAuth callback arrives.

```javascript
const state = crypto.randomBytes(16).toString('hex');
req.session.oauthState = state; // Verify in callback
```